# Decision guide: does this contract term go up?

This guide follows the escalation-flagger skill in the commercial-legal plugin of Anthropic's claude-for-legal repository. A *playbook* is the team's set of negotiating positions, and *fallbacks* are the range of terms it documents as acceptable when a contract departs from the stated position.

**Start in the right place.** The skill does not hold the thresholds. Calibration for what warrants escalation lives in the practice profile, `~/.claude/plugins/config/claude-for-legal/commercial-legal/CLAUDE.md`. Three things in it need checking: the playbook's stated position, its fallbacks, and its "automatic escalation regardless of dollar value" list.

**Is the term clearly inside the fallback range?** No escalation is needed.

**Is it clearly outside the range, or on the automatic-escalation list?** Escalate.

**Is its placement uncertain?** A term counts as uncertain when it is ambiguous, when it is novel, or when it is arguably inside the range but the argument for that is a stretch. Escalate anyway and state the uncertainty explicitly. The draft has two extra jobs here: it flags the specific question the approver must decide, and it explains why the skill could not confidently place the term inside the fallback. In the skill's words, "The approver narrows; the skill does not."

**Does the playbook say nothing about the term?** The skill instructs Claude not to guess a threshold. Claude is to ask the reviewing attorney whether this class of issue should escalate, then offer to record the answer in the practice profile. Recording it keeps later reviews of the same kind of term consistent.